Code that needs the ID of a just-deleted External Key will find it twice in the Claude API's response to `DELETE /v1/organizations/external_keys/{external_key_id}`. Two string fields hold it, and their values always match. The one to read is `external_key_id`. The duplicate, `id`, is the deprecated field of the Delete External Key response.